Stopping an unchecked user mod while the rest of its plugin loads takes more than a refusal in Claude Code v2.1.326 or later, where returning `{ refuse }` keeps out the whole plugin, including its MCP servers. The fail-closed `.catch` handler on a policy mod's `plugin.register` hook handles a thrown check more narrowly. Provided the check hasn't called `next` yet and the event carries `e.provides` (also v2.1.326 or later), it forwards a copy of the event with an empty `modules` list:

```javascript
if (e.provides && !next.called) return next({ ...e, provides: { ...e.provides, modules: [] } })
```